A museum-ticket availability checker is moving from Anthropic's ready-made agent loop to one the developer controls. To confirm that nothing changes for Claude, she plans to compare old and new transcripts, and she wants to know what the old version sent for browser actions left over after a failure.

The ready-made loop is the tool runner in the Python and TypeScript SDKs. For the beta browser toolset, its answer to a skipped call is the same one a manual loop has to produce. That `tool_result` has three distinguishing parts:

- `is_error` is true.
- `toolset_name` is copied from the skipped call.
- The content is the required sentence `Not executed: an earlier action in this turn failed.`

If her new loop stops at a turn's first failed call and answers the rest with those three parts, the skipped-call entries in both transcripts will match.